**A string where Sorbet now wants a symbol**

Sorbet reports `.new(type: "text")` as an error on classes such as `Anthropic::Beta::Sessions::BetaManagedAgentsTextBlock` once a project is on Claude Ruby SDK v2. Either line below type-checks:

```ruby
Anthropic::Beta::Sessions::BetaManagedAgentsTextBlock.new(type: :text, text: "Hello Claude!")
Anthropic::Beta::Sessions::BetaManagedAgentsTextBlock.new(text: "Hello Claude!")
```

The required one-value field is a `Symbol` in v2, and RBS narrows it to a literal like `:text` with no `type_` alias. Strings passed the check earlier because of `Type::OrSymbol`, which is gone along with `Type::TaggedSymbol`.